**Claude Code's network access requirements**

Claude Code's network access requirements are the set of hosts it must be able to reach, and those hosts belong on the allowlist in both proxy configuration and firewall rules. This matters most in containerized or restricted network environments. During first-run setup, Claude Code runs a connectivity check, and when that check can't reach `api.anthropic.com` or `platform.claude.com`, it points to these requirements.